**"Fix the export," then four follow-ups**

A user types a vague request to a coding agent on Claude Sonnet 5, then explains in later messages which file is involved, what result is wanted and what must stay unchanged. Compared with a single clear brief at the start, such a session tends to use tokens less efficiently, and at times it yields weaker work. The cause is an underspecified prompt spread across several user turns.